Marta administers her company's Anthropic organization and is tidying up after a project ended. One old key configuration is no longer wanted, but her attempt to remove it was refused, and she suspects a team workspace is still pointing at it.

The call she needs is Delete External Key, part of the beta organization API in the Claude API. It deletes an external key config, identified by its ID in the path:

```
DELETE /v1/organizations/external_keys/{external_key_id}
```

Her suspicion matches a stated condition of the endpoint: the request is rejected if any workspace still references this config. A single remaining reference is enough to block the deletion. Marta therefore has to make sure that no workspace references the config any longer, and then send the same `DELETE` request again with the config's ID.